Working with a plugin marketplace, Claude Code needs two kinds of location: where to get the `marketplace.json` file that lists the plugins, and where to get each listed plugin. The first location is given by a marketplace source, an object written in settings or built by `claude plugin marketplace add`. The second is given by the plugin source in each plugin's entry in `marketplace.json`.